# Decision guide: what happens when Claude Code aborts a stalled request

The banner `Waiting for API response · will retry in … · check your network` tells you that a Claude Code request has received no data for 20 seconds or more. Nothing has failed at that moment. The timer in the banner counts down to the abort of the stalled connection, and the result of that abort depends on how far Claude got.

| Progress when the abort happens | What Claude Code does |
| :- | :- |
| No block of text or tool call completed, and none started after thinking finished | Retries the request or ends the turn with an error |
| A text block or tool call completed, or one started after thinking finished, but the response is unfinished | Keeps the completed work, continues the turn from any finished tool calls, and shows `The response above may be incomplete` |
| The response is finished | Ends the turn normally |

The middle row has a variation. In a non-interactive session, and for a subagent's response in any kind of session, Claude Code may prompt Claude to continue the response first.

**Check which threshold applies to you.** The delay before the banner varies by version and connection:

- Before v2.1.185, it appeared after 10 seconds and was worded differently.
- From v2.1.309, it waits 45 seconds on a Claude apps gateway session, on Claude Platform on AWS with `ANTHROPIC_AWS_BASE_URL` set, and when `ANTHROPIC_BASE_URL` names a host other than the Anthropic API, such as an LLM gateway.
- Those same gateway connections used 20 seconds before v2.1.309.

If you use a gateway and the banner keeps coming and going while Claude thinks, updating to v2.1.309 or later is the step to take.